Each time you publish an agent identity key set for a self-hosted Claude Managed Agents deployment, the administrators of all your authorization servers should get a copy if the deployment uses workload authorization grants. With those grants, the parties affected by a planned key change or a leak extend beyond MCP servers and gateways. Every authorization server is treated as a receiver, as is the client registration behind each `client_id` setting.